**Q: How do I tell if prompt caching is actually doing anything on my contextualization calls?**

Look at the `usage` object on the Messages API response. The Claude Cookbook guide "Enhancing RAG with Contextual Retrieval" (September 13, 2024) prints four fields with the Anthropic Python SDK:

```python
print(f"Input tokens: {response.usage.input_tokens}")
print(f"Output tokens: {response.usage.output_tokens}")
print(f"Cache creation input tokens: {response.usage.cache_creation_input_tokens}")
print(f"Cache read input tokens: {response.usage.cache_read_input_tokens}")
```

Here `response` is what `client.messages.create` returned. `cache_creation_input_tokens` counts input tokens written to the cache, and `cache_read_input_tokens` counts input tokens read from it. Adding `cache_control` does not guarantee nonzero numbers: the guide's own single-chunk sample showed 3412 input tokens, 76 output tokens, and 0 for both cache fields.